A medical billing startup sends patient claims to Claude under Anthropic's HIPAA readiness arrangement. It now plans a fallback route through Amazon Bedrock and an external logging service that stores each request. Does the existing coverage stretch to those two additions?

It does not. Anthropic's HIPAA readiness excludes the partner-operated platforms, which are Amazon Bedrock and Claude Models on Google Cloud (Google managed). On those the cloud provider is the data processor, and that platform's own compliance documentation applies. Claude Models on Google Cloud (Anthropic managed) is a different offering, where HIPAA readiness does apply to supported eligible features.

Third-party integrations are excluded too: data processed by external tools or services connected to the application is not covered. The startup therefore needs to consult Bedrock's compliance documentation and evaluate the logging service separately before claims flow to either.